Three separate moments get a security check in the plugin-structure skill's advanced Claude Code plugin example: the start of a session, when permissions are validated; the point before a write, when secrets are scanned for; and completion, when configuration is audited. These multiple hooks together make up the security automation of `enterprise-devops`, the made-up plugin described in the plugin-dev plugin of Anthropic's claude-plugins-official repository.